One hour versus several days is the usual trade: a short audit at the start routinely spares a team days spent pursuing differences that are not real. The stakes grow when a Claude API prompt or configuration is tuned over repeated rounds (a hillclimb), since a broken eval's misdirection is multiplied and the apparent gains belong to an artifact. Running the eval health checklist once more, before the first full paid pass and before round 1 of the hillclimb, guards against this.